Aisha edits onboarding videos and has asked a developer for a tool that sends her finished files to Zoom and then shows everything already stored there. The developer needs to know whether one permission handles both jobs. In the classic OAuth scopes reference of the Zoom plugin for Claude (Anthropic's knowledge-work-plugins repository), the two jobs fall under separate scopes, which are named permissions an app requests. Uploading is covered by `video_mgmt_file:write` and `video_mgmt_file:write:admin`, each associated with a single API, Upload file for video management. Listing is covered by `video_mgmt_videos:read` and `video_mgmt_videos:read:admin`, each associated with a single API, List all videos. For Aisha's tool, the developer takes one scope from the file family for the upload and one from the videos family for the list.